**We added a scope to our Zoom User OAuth app last week, but people who installed it earlier still get scope errors. Could the timing explain it?**

It could. The token troubleshooting guide in the Zoom plugin for Claude notes that scope changes require re-consent for User OAuth apps, meaning apps that act on behalf of users who authorized them. If scopes are added after users have already installed or authorized the app, those existing users may need to reauthorize before the new scopes are granted. The fix pattern the guide lists for User OAuth has two parts: add the missing scopes, then have users reauthorize.